Under the TypeScript reference custom tool loop for Claude Managed Agents (beta), a `user.tool_confirmation` decides its call if it is the first one processed, whoever sent it. An allow also ends an approval prompt that is still open.

```typescript
{
  type: "user.tool_confirmation",
  tool_use_id: call.id,
  result: approved ? "allow" : "deny"
}
```

Since the sender isn't considered, a script able to use an API key, a Claude API access token or a self-hosted worker's cloud credentials can approve its own call. Keep all three out of the script's reach.